Getting a `workers.dev` URL for the Cloudflare Worker sandbox demo in anthropics/claude-quickstarts takes one config value and two secrets. Once `npm install` has run, `wrangler.toml` receives the environment's `env_...` ID under the name `ANTHROPIC_ENVIRONMENT_ID`. The environment key and the webhook secret are stored with Wrangler, and the latter may start as a placeholder:

```sh
npx wrangler secret put ANTHROPIC_ENVIRONMENT_KEY
npx wrangler secret put ANTHROPIC_WEBHOOK_SECRET    # any placeholder for now
```

The URL is then printed by `npx wrangler deploy`.